"AI in career planning" is a lesson in Claude Academy's AI Fluency for Students course. It teaches students to treat an AI such as Claude as a thinking partner while they plan a career. The lesson sets that role against two others that it rejects: a machine that makes career decisions on the student's behalf, and a generator of generic content for the student to submit.